`BetaManagedAgentsWebFetchURLSourcesParams`, the Claude Managed Agents beta API object that sets which sources contribute URLs the `web_fetch` tool may fetch, has three keys and one forbidden combination. Setting all three keys to "none" is rejected. Each key defaults to "all", and "none" means that the source in question contributes no URLs that may be fetched.